A swap spread is the swap rate minus the government yield, and the LSEG plugin for Claude computes one at every tenor of the swap curve. The government yields have to be in the same currency as the swap rates. Under the `/analyze-swap-curve` command in anthropics/financial-services, Claude gets those yields in the step "Overlay the Government Curve", where it first lists and then calculates with the `interest_rate_curve` tool.